A game studio generates shopkeeper dialogue with Claude and is moving part of its traffic from the Claude API to Claude in Microsoft Foundry. The engineers wonder whether their character sheet, about 900 tokens long, will still be long enough to be reused cheaply after the move.

Prompt caching requires a minimum prompt length that belongs to the model: 512, 1,024, 2,048 or 4,096 tokens. That minimum stays the same wherever the model is offered on the Claude API, Claude Platform on AWS, Claude Models on Google Cloud (Google managed) and Claude in Microsoft Foundry. On Claude Sonnet 5.6, whose minimum is 512 tokens, the sheet qualifies on any of these platforms that offers the model.

Amazon Bedrock (`bedrock-mantle`) is operated by AWS. Its minimums, failure behavior and usage field names are given in the [Bedrock prompt caching documentation](https://docs.aws.amazon.com/bedrock/latest/userguide/prompt-caching.html), which the team should check before sending traffic there.